`oauth_setup.py` and `managed_agents.py` are two Python files in the Sentry triage quickstart for Claude Managed Agents (`managed-agents/sentry` in anthropics/claude-quickstarts). The first runs browser OAuth with PKCE, then creates and validates the `mcp_oauth` vault credential. The second is shared code: it holds the client, the loading of env and `sentry-config.json`, the `claude-lock.json` lookup, and event streaming.